**One push token for everyone is the wrong shortcut**

To get pushes working quickly, Lena, a platform engineer at a retailer, copied an organization-wide access token into the image that all teams' Claude sessions use.

She should remove it. On a Claude Code self-hosted runner (public beta on Team and Enterprise plans), a credential in a shared image is available to every session that image runs, whoever started it. Long-lived or broadly scoped push credentials don't belong there.

The recommended setup mints credentials per session. The runner's wrapper script exchanges the session JWT with Lena's own token service for a short-lived, least-scoped token based on the session's creator. She pairs that with an ephemeral per-session container, destroyed when the runner process exits, which requires `--capacity 1`. If her runners sit behind a self-hosted Agent Proxy, the JWT exchange needs a runner that registers directly.